# Choosing a KoalaFix Tool: A Decision Guide

KoalaFix is a Claude marketplace connector that gives a software team one shared memory across its AI tools. It has ten tools: `docs_read`, `docs_search`, `open`, `recall`, `remember`, `save`, `settle`, `share`, `verify` and `work`. This guide covers the choice among seven of them.

**You want to know what the team already knows.** Use `recall`. The answer begins with a verdict, followed by the facts, the notes and teammates' work. Saved facts and notes are not edited by a recall. It does have side effects: it logs what was read, extends your own work leases and can flag team searches that repeatedly go unanswered.

**The team has made a decision, set a rule or established a fact.** Use `remember`, which records it under a name. Earlier values stay in its history.

**You have checked an existing fact.** Use `verify`. It either marks that the fact's source still holds or records the new value.

**You are starting, ending or passing on a task.** Use `work`. With it you claim a task, see overlapping work, finish the task or hand it to a teammate.

**You need to see what is outstanding.** Use `open`, which lists what is waiting on you or on the team, who owns each item and how it closes.

**Your question is about KoalaFix itself.** Use `docs_search` to search the help pages and `docs_read` to read them. Together they answer "how do I..." questions from KoalaFix's own docs.